If an API that your sandboxes call expects its credential in a header other than `Authorization`, the egress gateway of self-hosted Claude Managed Agents has to be allowed to fill that header. You allow it by writing a header list of your own. That list takes the place of the default, so name `Authorization` in it alongside the new header. The list goes in `egress.swap_header_names` (`CMA_EGRESS__SWAP_HEADER_NAMES`). Set it only together with `egress.gateway_enabled: true`, because otherwise the server won't start.